# Code review: the `ActionButton` component

The component under review is `client/components/ActionButton.tsx` from the Actions Specification (v2) of the Claude Agent SDK email-agent demo, written in TypeScript. It draws one action instance, meaning an operation that the agent prepared with its parameters filled in, as a button in the chat.

```typescript
interface ActionButtonProps {
  action: ActionInstance;
  onExecute: (instanceId: string) => void;
  loading?: boolean;
}

export function ActionButton({ action, onExecute, loading }: ActionButtonProps) {
  const styleClass = {
    primary: "bg-blue-600 hover:bg-blue-700 text-white",
    secondary: "bg-gray-200 hover:bg-gray-300 text-gray-800",
    danger: "bg-red-600 hover:bg-red-700 text-white"
  }[action.style || "primary"];

  return (
    <button
      onClick={() => onExecute(action.instanceId)}
      disabled={loading}
      className={`
        px-3 py-1.5 rounded-md text-sm font-medium
        transition-colors duration-200
        disabled:opacity-50 disabled:cursor-not-allowed
        ${styleClass}
      `}
      title={action.description}
    >
      {loading ? "..." : action.label}
    </button>
  );
}
```

**Props.** Two are required, `action` and `onExecute`, and `loading` is optional. A click passes only `action.instanceId` to `onExecute`, so the component itself sends nothing over the network and leaves that to its parent.

**Text.** The visible text is `action.label`, and `action.description` goes into the `title` attribute. When `loading` is true, the label gives way to "..." and the button is disabled.

**Color.** The lookup turns `primary` blue, `secondary` gray and `danger` red. The expression `action.style || "primary"` gives an instance with no style the blue `primary` look.

**What the colors mean.** The three keys match the three styles that the agent chooses from. `primary` marks main recommended actions, `secondary` marks optional or alternative ones, and `danger` marks destructive or risky ones such as delete or bulk archive. Because of the fallback, a bulk archive action appears red only if its instance sets `style` to `danger`.